**Q: What's the cleanup order when someone turns off video or leaves, in the Zoom plugin's raw capture code?**

The order is unsubscribe, delete, then erase. In the Raw Video Capture example for the Zoom Video SDK on Windows, `StopCapture` looks the user up in both the pipe map and the capture map. If both entries exist, it calls `unSubscribe` on the user's raw data pipe with the capture delegate, deletes the delegate, and erases both entries:

```cpp
pipeIt->second->unSubscribe(captureIt->second);
delete captureIt->second;

m_pipes.erase(pipeIt);
m_captures.erase(captureIt);
```

Besides running when a user's video goes off, `StopCapture` is called for each departing user in the `onUserLeave` callback. The destructor of the session delegate, `MyDelegate`, deletes any captures that remain in `m_captures`.